### The awaited `list` result isn't the array I expected

**Asked:** With Claude Managed Agents in TypeScript I wrote `const events = await client.beta.sessions.events.list(session.id)` and treated `events` as a plain array. Where are the session's events kept?

**Answered:** They sit one level down, in the `data` property of the awaited result. Polling code therefore iterates over `events.data`, and each item exposes `type` and `id`:

```typescript
const events = await client.beta.sessions.events.list(session.id);
for (const event of events.data) {
  console.log(`${event.type}: ${event.id}`);
}
```

An ordinary `for...of` does the job on `events.data`. The `for await` form goes with the other reading method, `client.beta.sessions.events.stream(session.id)`, which delivers a session's events live instead of on request.